At a university research lab, the IT lead wants students to see and confirm each web page that Claude reads while they code. So far she has pasted "check with me before opening a link" into a shared prompt template, and students often delete the line.

Claude Desktop on third-party (3P) has a configuration setting for this. She sets `WebFetch` to `"ask"` in `builtinToolPolicy`, and every fetch that Claude makes with Web Fetch, the built-in tool that retrieves a URL, then requires approval in Code sessions. The setting isn't limited to Code: it also applies in the Claude tab, so students get approval requests there too.

The egress allowlist, `allowedEgressHosts`, wouldn't do this job. In Code sessions it doesn't block fetches to unlisted hosts, and in Auto mode, the default for new sessions, Claude Code doesn't ask before making them.